# Event-by-event reference for a stream with server-side fallback

Each event type in a streamed Claude API response has one job in a handler that supports server-side fallback. This beta feature (header `server-side-fallback-2026-07-01`; Claude API and Claude Models on Google Cloud (Anthropic managed)) lets the API retry a refused request on another model in the same call, possibly midway through the stream. The expressions below are for the Python SDK, inside `for event in stream:`.

| `event.type` | Condition | Action |
|---|---|---|
| `message_start` | none | Set `model = event.message.model` |
| `content_block_start` | `event.content_block.type == "fallback"` | With `block = event.content_block`, set `model = block.to.model` |
| `content_block_delta` | `event.delta.type == "text_delta"` | Print `event.delta.text` |
| `message_delta` | none | Report `model` and `event.delta.stop_reason` |

**Why the handover is read at `content_block_start`.** A `fallback` block has no deltas. When another model takes over partway through, `content_block_stop` first closes whichever block was open. The `fallback` block then opens and closes with nothing in between, and a fresh `text` block begins at the following index. A handler that looks only at `content_block_delta` events prints all the text but never sees the model change.

**Why `model` is reported last.** The variable starts from `message_start` and may be replaced at any `fallback` block, so `message_delta` is a convenient place to print it alongside the stop reason:

```python
print(f"\n{model} {event.delta.stop_reason}")
```

**What the stop reason decides.** Fallback does not rule out a refusal. A `stop_reason` of `refusal` says that no model produced an answer, and the app should throw away the text it displayed.